**Q: Once my StockPilot agent is deployed, how do I see what it actually did when it answered a question?**

Run a session from the command line and then open it in the Console. The StockPilot workshop's first example is:

```bash
uv run stockpilot --agent starter "What's the stock for SKU-0042 at WH-EAST?"
```

Refresh the Console and a new session appears under your agent on Claude Managed Agents. Clicking into it shows the full transcript: every tool call, every Bash command the agent ran in its sandbox, and the skill files it loaded. The workshop treats this transcript as your debugging surface for the rest of the exercise. The eval CLI tells you PASS or FAIL, and the Console shows you why.